`cf[NNNNN]` is one of two ways to refer to a custom field in JQL, the query syntax for Jira issue search, with `NNNNN` standing in for the field's number. The other way is the field's name in double quotes, as in `"Custom Field Name"`. The jira-api skill in the `anthropics/claude-tag-plugins` repository lists both forms among its JQL clauses, alongside built-in ones such as `project` and `status`.

```
cf[NNNNN] IS NOT EMPTY
"Custom Field Name" IS NOT EMPTY
```